**Our OpenTelemetry export from the Claude API works, but some requests never get a server-side span. I assumed that with a destination configured, every request gets traced. Is the API dropping them at random?**

That assumption has an exception. Having a destination (the OTLP endpoint that the Claude API sends spans to) doesn't override your own sampling decision. When a request carries a W3C `traceparent` header whose sampled flag is off, the Claude API emits no span for that request.

Look at the `traceparent` headers on the requests that are missing. If the flag is off, the gap comes from the sampling choice that the request carried. If the flag is on, check next that an enabled destination covers the workspace those requests use.